**`sandbox.network.allowLocalPorts` in Claude Code**

`sandbox.network.allowLocalPorts` is a setting, added in Claude Code 2.1.352, that lets sandboxed commands on macOS connect to specific localhost ports. The same release improved how Node's `fetch` and `https` are handled in the macOS and Linux sandbox. When they can't reach an allowed host, Claude is told to retry with the variable below, which sandbox auto-allow now accepts.

```
NODE_USE_ENV_PROXY=1
```